**I assume Curative sped up rate approvals by simply giving its negotiating agent more authority. Is that how they did it?**

Not according to CEO Fred Turner, who said: "Having a second agent review rates worked better than just giving Gwen more authority." Gwen is the health insurer's provider-contracting agent, and the second agent is a rate reviewer that runs on Claude Sonnet.

When Gwen wants to exceed its standard rate template, it writes out why, and the reviewer decides whether the rate makes sense. Anthropic's November 10, 2026 article reported that the Sonnet reviewer clears about two-thirds of Gwen's requests. Anything non-standard goes to Turner for approval.